**Enterprise Data Controls alone: no bucket to supply**

Enterprise Data Controls is included in the Enterprise Frontier Safeguards (EFS) application on Claude Platform and shares the EFS terms, which the company can't un-accept on its own. Sharing the terms doesn't mean sharing every setup task. A company that accepts them only for Enterprise Data Controls isn't required to provide its own storage bucket. Companies that use EFS itself, a beta feature, continue to the step of adding cloud resources.